**Reading an API key object in the Claude Admin API**

When the Claude Admin API returns an API key, three fields describe its lifetime, its identity and its reach. They answer separate questions, and `null` means something different in each field that allows it.

The field `expires_at` gives the time at which the key expires. Keys created without an expiration carry `null` there.

The field `principal` names the identity that the key acts as, and it separates the three kinds of key:

| Kind of key | `principal` |
| --- | --- |
| Personal key | `{"type": "user_actor", "user_id": "user_..."}` |
| Service account key | `{"type": "service_account_actor", "service_account_id": "svac_..."}` |
| Workspace key | `null` |

A service account is a non-human identity, with an ID that begins `svac_`.

The field `scope` tells where the key can be used. A key confined to a single workspace shows `{"type": "workspace", "workspace_id": "wrkspc_..."}`. A key scoped to the whole organization shows `{"type": "organization"}` and is able to work in several workspaces.

Scope also decides which list requests return a key. An organization-scoped key never matches a `workspace_id` filter, whichever workspace is named. Passing the default workspace's ID is no exception: that filter yields only the keys scoped to the default workspace. Organization-scoped keys appear when `workspace_id` is omitted, because the list then holds every Developer API key that the calling credential is able to list.

Consider a key whose `principal` has type `service_account_actor`, whose `scope` is `{"type": "organization"}`, and whose `expires_at` is `null`. It acts as a service account, can work in more than one workspace, has no expiration, and is absent from every workspace-filtered list.